**I ran `claude mcp remove` on a remote server I'd signed into with OAuth. That kills the tokens completely, doesn't it?**

Only on Claude Code's side. Removing a remote MCP (Model Context Protocol) server deletes the OAuth tokens and client registration that Claude Code had stored for it. The authorization server that issued those tokens isn't asked to revoke them.

For revocation, log out in your shell first and remove the server second:

```bash
claude mcp logout <name>
claude mcp remove <name>
```

`claude mcp logout` revokes the tokens only where the authorization server supports revocation. Keep that order, with logout ahead of remove, whenever you want the tokens revoked as well as deleted.